Running a Claude Managed Agents self-hosted worker as a non-root user raises a question: can that user create directories under `/mnt/memory`? The SDK `EnvironmentWorker` (Python, TypeScript, Go) needs that ability in order to mount attached memory stores. When it is missing, two messages appear in the worker's log: `cannot create the memory store's folder` and `the worker host must make this mount path writable`. Creating the path and assigning it to the worker's user resolves them:

```
mkdir -p /mnt/memory && chown <worker-user> /mnt/memory
```